Suppose a user keeps one chat open for a long time and it gets summarized three times. Which summary defines the prompt? In the Claude Messages API it is the third, since the latest summary stands in for everything that precedes it. Repeated summarization is normal for long-running conversations under threshold compaction (beta `compact-2026-01-12`), which condenses older context at a token threshold. The final state of the prompt is reflected by whichever `compaction` block appears last.